**How a Managed Agents workflow run ends, and the phases of its plan**

A workflow run in the beta Claude Managed Agents API ends in one of three ways. It completes (`BetaManagedAgentsWorkflowRunResultCompleted`), ends in an error (`BetaManagedAgentsWorkflowRunResultErrorObject`) or is stopped (`BetaManagedAgentsWorkflowRunResultStopped`). These three outcomes form the union `BetaManagedAgentsWorkflowRunResult`. The run's plan declares phases, and the object type for each such declared phase is `BetaManagedAgentsWorkflowRunPhase`.